**Security wants full TLS inspection on the MCP tunnel, no exemptions. What should I tell them before we agree?**

Tell them two things. When a forward proxy inspects all connections of a Claude Enterprise MCP tunnel stack instead of exempting the tunnel client, the proxy can read both tokens, the connect token and the setup token, and it can send its own requests to your MCP servers.

The choice also brings configuration work for `elm.relay.anthropic.com` and `maple.relay.anthropic.com`, which the tunnel client reaches over WebSocket. The proxy must allow the upgrade over HTTP/1.1, pass `Authorization` and `X-Relay-*` headers unchanged, allow binary messages of up to 128 KiB, and forward binary messages, pings, and pongs with no added delay.